"Coverage under your BAA" is the value that Anthropic assigns each Claude Code and Cowork feature for Claude Enterprise organizations with the HIPAA configuration applied, where BAA stands for Business Associate Agreement. "Covered" means the BAA covers the feature, so members can process protected health information (PHI) with it. "Not covered" means members can use it, right away or after an Owner turns it on, but must keep PHI out. "Not available" means the feature is unavailable while the configuration is applied, so coverage doesn't come up.